**Porting an advisor request that names a Fable or Haiku model**

Someone taking a Messages API request with a tool of type `advisor_20260301` to Claude Models on Google Cloud (Anthropic managed) needs to know whether the models involved are supported. That tool type is the advisor tool, in beta there, which lets an executor model consult a stronger model. Five Fable and Haiku models are on its list: Claude Haiku 4.5 and 5.5, plus Claude Fable 5, 5.1 and 5.2.